A reliability engineer knows that a conveyor has failed several times over the years and that technicians typed comments each time they closed the job. Nobody has ever read those comments side by side.

When that conveyor goes down again, the `breakdown-to-next-report` skill in Anthropic's Claude for Manufacturing plugin tells Claude to read four kinds of evidence together: the recent sensor window, the maintenance history including its free-text close-out notes, the technician's photographs, and the manufacturer's manual. Close-out notes are the comments written when a maintenance job is closed. The skill calls them "the highest-signal input and the least used," because they hold what the technician actually wrote about what they found, in prose, which nobody ever aggregates. This reading is step 2 of the chain, and the ranking of likely causes follows it.